A developer at a catering firm wants to describe, in a machine-readable way, the shape of output she expects from the Claude Messages API: a dish name and a number of servings. She needs to know how such a description is written.

The Messages API defines the `JSONOutputFormat` object for this, and it has two fields. The `type` field holds the fixed string `"json_schema"`. The `schema` field is a map that holds the JSON schema of the format, so her description of the dish name and the servings goes there:

```json
{
  "type": "json_schema",
  "schema": {
    "type": "object",
    "properties": {
      "dish": {"type": "string"},
      "servings": {"type": "number"}
    },
    "required": ["dish", "servings"]
  }
}
```

The outer `type` identifies the object as a JSON schema format. The `type` values inside `schema` belong to her own schema.